A grants officer faces thousands of applications from charities and a short deadline, and asks whether anyone has used a conversational tool for that sort of review. Smartsheet's corporate social responsibility team did. It used the Smartsheet MCP Connector, the integration that lets people view, create and manage Smartsheet work from a Claude conversation, to evaluate 3,200+ nonprofit applications in under an hour. Nobody at Smartsheet had planned for this use. It surfaced on its own within days of the connector's early access launch. For the grants officer, the relevant details are the volume, the time taken, and the fact that the users were a corporate social responsibility team working through the connector.